Three outcomes are possible when a TypeScript Agent SDK application asks Claude Code to background running work. A tool use ID that corresponds to no foreground task yields `false`. A successful move yields `true`, and so does any call made with no ID at all. A session with background tasks turned off, such as through `CLAUDE_CODE_DISABLE_BACKGROUND_TASKS`, gives a rejected promise instead of a boolean, with every task left where it was. These are the results of `backgroundTasks(toolUseId?)` on the `Query` object, available from SDK v0.2.139.